**Decision guide: matching a mockup to Claude's MCP App style tokens**

A developer turning a mockup into an MCP App, an interactive UI that runs within Claude's conversation, can map its values to the CSS custom properties that the host client provides automatically. Radius, border width, and shadow tokens arrive along with the color and typography ones, and using them makes the app feel native to Claude.

**Which corner token fits?** Match by pixel value. A 4px corner is `border-radius-xs`, 6px is `border-radius-sm`, 8px is `border-radius-md`, 10px is `border-radius-lg`, 12px is `border-radius-xl`, and 9999px is `border-radius-full`. Those six make up the whole radius scale.

**Which shadow token fits?** When the mockup shows one faint shadow, compare it with `shadow-hairline`, a single layer defined as `0 1px 2px 0 rgba(0, 0, 0, 0.05)`. For a stacked shadow, compare it with the three two-layer tokens:

| Token | First layer | Second layer |
| :- | :- | :- |
| `shadow-sm` | `0 1px 3px 0 rgba(0, 0, 0, 0.1)` | `0 1px 2px -1px rgba(0, 0, 0, 0.1)` |
| `shadow-md` | `0 4px 6px -1px rgba(0, 0, 0, 0.1)` | `0 2px 4px -2px rgba(0, 0, 0, 0.1)` |
| `shadow-lg` | `0 10px 15px -3px rgba(0, 0, 0, 0.1)` | `0 4px 6px -4px rgba(0, 0, 0, 0.1)` |

**What base does the app root need?** Start from the container pattern in Claude's design guidelines, which combines primary colors with medium text:

```css
.my-app {
  background: var(--color-background-primary);
  color: var(--color-text-primary);
  font-size: var(--font-text-md-size);
  line-height: var(--font-text-md-line-height);
}
```